None of the offered choices may fit what a user wants for their Claude app's eval, and in that case a free-text option lets them type their own answer. Nobody has to add that option by hand, because `AskUserQuestion` appends it automatically. This is the tool that puts decisions to the user in `/claude-api build-eval`, a `claude-api` skill command, where a single call groups up to four related questions with two to four concrete options apiece.